Where in the request does a description of the reply's shape belong? A developer on a dog-walking marketplace has been pasting it into the user message and hoping for the best.

The Messages API has a dedicated place for it. JSON outputs, part of structured outputs, use an `output_config` field at the same level as `model`, `max_tokens` and `messages`. Inside it, `format` holds `"type": "json_schema"` and the `schema` itself:

```json
{
  "model": "claude-opus-5-6",
  "max_tokens": 1024,
  "messages": [
    {"role": "user", "content": "Extract the booking: Biscuit needs a walk in Elm Park and pulls on the lead."}
  ],
  "output_config": {
    "format": {
      "type": "json_schema",
      "schema": {
        "type": "object",
        "properties": {
          "dog_name": {"type": "string"},
          "location": {"type": "string"},
          "pulls_on_lead": {"type": "boolean"}
        },
        "required": ["dog_name", "location", "pulls_on_lead"],
        "additionalProperties": false
      }
    }
  }
}
```

This schema mirrors Anthropic's own example: an `object` with `properties`, a `required` array that names every property, and `"additionalProperties": false`. The JSON reply arrives in the response's text content block.